Pre-warming is a Claude API prompt caching technique aimed at the first request after a quiet spell. It is appropriate only where a user sees the wait on that request; if nobody is watching, it should be skipped. Pre-warming is billed, so any proposal to use it should state the cost right beside the seconds it saves.